`PermissionRequest` is the Claude Code hook event that fires when a tool call needs a permission decision. It sits inside the agentic loop along with the other tool-call events. As with any hook event, Claude Code passes JSON context to the user-defined handler whose matcher matches, and the handler can inspect that input, take action, and optionally return a decision.